**Starting Claude's answer for it**

Diego builds a quiz checker for a tutoring company. He wants a bare answer letter, but he keeps trimming introductory sentences with regular expressions.

The Claude Messages API offers prefill for this. When the final item in `messages` uses the `assistant` role, the response continues immediately from that content, which constrains part of the answer:

```json
[
  {"role": "user", "content": "What's the Greek name for Sun? (A) Sol (B) Helios (C) Sun"},
  {"role": "assistant", "content": "The best answer is ("}
]
```

The reply picks up right after the open parenthesis, where the letter belongs.

Prefill depends on the model. On models that don't support it, creating a message that ends with a partial `assistant` response returns a 400 error. Diego should confirm that his chosen model supports prefill before he deletes the regular expressions.